**Q: What does the response look like after I successfully update a Claude Tag bundle's plugins? I need to parse it.**

The Claude API's beta Update Bundle Plugins endpoint for Claude Tag (`POST /v1/organizations/claude_tag/bundles/{bundle_id}/plugins`) returns a `BetaClaudeTagBundlePlugins` object, which represents the Plugins that the Bundle holds. A 200 response looks like this:

```json
{
  "bundle_id": "capp_011CZkZjLP1cWxj5EtMmdgbq",
  "plugin_ids": [
    "plugin_01JyHfbRkZvD1gW7oTqXc3Ne"
  ],
  "type": "bundle_plugins"
}
```

In this example, `bundle_id` is the Bundle's `capp_` identifier, `plugin_ids` lists the single Plugin that it holds, and `type` has the value `bundle_plugins`. Those Plugins load in the sessions that can use the Bundle.